A product manager at a real estate agency is planning virtual home tours in the company's Flutter app. In her planning notes she calls each tour a "Zoom Meeting", assuming that anything built on Zoom's video tools is the same thing people join from a meeting invitation.

The zoom-video-sdk-flutter skill in the partner-built Zoom plugin (repository anthropics/knowledge-work-plugins) draws a distinction here. Its first core note reads: "Video SDK sessions are custom sessions, not Zoom Meetings." What her team builds with the Zoom Video SDK in Flutter is therefore a custom real-time video session, and her notes should call it that. If the agency does want a meeting flow, the same plugin has a separate slash workflow, `/build-zoom-meeting-app`, described as building an embedded or managed Zoom meeting flow.